**What happens to subagents when a cloud session restarts**

After a restart of a cloud session, subagents pick up again automatically, and the user is still able to answer the permission prompts that they show. This behavior belongs to Claude Code on the web, where it was added on December 9, 2026, as part of Claude Code 2.1.341.